**Q: `/fork`, `/subtask`, `/branch`: they sound the same to me. Which one do I want in Claude Code?**

Decide by where you want to end up and where the result should go:

- `/fork` copies the conversation into a background session, and you keep working in the original.
- `/subtask` hands a side task to a subagent, and its result comes back into the conversation you're in.
- `/branch` switches you into a copy yourself.

So pick `/subtask` when this conversation needs the answer, `/branch` when you want to move over, and `/fork` for a copy working in the background. With agent view turned off, `/fork` starts a forked subagent instead.